**Where a chemist asks Anthropic for research credits**

A chemistry professor, Tomás Herrera, heard at a conference that Anthropic gives free API credits to scientists. He has drafted a long email describing his work on applying generative AI to reaction data, but he cannot decide whom to send it to.

The route in is a form. Researchers who apply generative AI to scientific research request credits from Anthropic's AI for Science Program by completing its online application form, which asks for details about the team and the research project:

https://docs.google.com/forms/d/e/1FAIpQLSfwDGfVg2lHJ0cc0oF_ilEnjvr_r4_paYi7VLlr5cLNXASdvA/viewform?usp=header

Tomás can reuse his draft there, describing who is on his team and what the project does. The program serves researchers in academia and nonprofit organizations, and completing the form means he might qualify; Anthropic still evaluates each submission before awarding credits.